**Where should I kick off live transcription in a Zoom Video SDK Windows app? I'm looking at the C++ example in the Zoom plugin.**

Start it from the session-join callback. The partner-built Zoom plugin in the anthropics/knowledge-work-plugins GitHub repository includes a C++ live transcription example for the Zoom Video SDK on Windows. There, a class named `MyDelegate` derives from `IZoomVideoSDKDelegate` and receives the SDK's callbacks. Its constructor creates a `TranscriptionManager`, the example's own wrapper class around the SDK's transcription helper, and `onSessionJoin()` calls `StartTranscription()`:

```cpp
class MyDelegate : public IZoomVideoSDKDelegate {
private:
    TranscriptionManager* m_transcription;

public:
    MyDelegate(IZoomVideoSDK* sdk) {
        m_transcription = new TranscriptionManager(sdk);
    }

    void onSessionJoin() override {
        // Start transcription
        m_transcription->StartTranscription();
    }

    // ... other callbacks
};
```

So the manager exists from construction, while captions begin once the session has been joined.